**Can one Claude Managed Agents agent mix Anthropic's PDF skill with a skill my team wrote? The `skill_id` values look nothing alike, which makes me think I've got something wrong.**

Mixing them works, and the mismatch is expected. An Anthropic skill uses `type: "anthropic"`, and its `skill_id` is a skill name such as `"xlsx"` or `"pdf"`. A custom skill uses `type: "custom"`, and its `skill_id` is the ID from the Skills API, such as `"skill_abc123"`. Both go in the `skills` array of the agent definition. In the TypeScript SDK:

```ts
const agent = await client.beta.agents.create({
  name: "Document Agent",
  model: "claude-opus-5-6",
  system: "You summarize documents.",
  skills: [
    { type: "anthropic", skill_id: "pdf" },
    { type: "custom", skill_id: "skill_abc123" },
  ],
});
```

`GET /v1/skills` lists skills if you need to find your team's ID.